An engineering director cares about only two tools, GitHub and Atlassian, and only when developers use them from Claude Code. Her script currently downloads every row and throws most of them away.

The `filter[]` parameter on the Claude API's beta Get Connector Usage endpoint narrows results on the server. Each entry has the form `dimension:value`. Repeating a dimension means OR, and combining different dimensions means AND:

```
GET /v1/organizations/analytics/connectors?date=2026-06-08&filter[]=connector_name:github&filter[]=connector_name:atlassian&filter[]=product:claude_code
```

This reads as (GitHub or Atlassian) and Claude Code. The supported dimensions are `connector_name`, `product`, `rbac_group_id` and `user_id`; another example is `filter[]=rbac_group_id:{id}`. An unsupported dimension returns 400, and a request can hold at most 100 entries. Her organization needs a Claude Enterprise plan and an API key with the `read:analytics` scope.